Tomás is an intern writing his first Terraform block. He has been asked to read the details of the access set that Claude uses in the design team's Slack channel, and he knows it only by its name. He wonders what he has to fill in.

The `anthropic_beta_claude_tag_bundle` data source in the Anthropic Terraform provider has one required argument, `bundle_id`, a String. It takes the identifier of the Bundle (a named set of access that Claude can use in a Slack channel or workspace), and that identifier starts with `capp_`. The name alone is not enough, because `display_name` is read-only, so Tomás needs the identifier.

```hcl
data "anthropic_beta_claude_tag_bundle" "design" {
  bundle_id = "capp_..." # replace with the Bundle's identifier
}
```

Once the data source is read, the read-only `id` attribute holds that same `capp_` identifier.